An operations analyst reviewing a session log notices that a helper failed to fetch estate documents, so the main assistant fetched them directly. Her question: did that fallback follow the same system-specific rules the helper would have used?

It is supposed to. In the estate-and-tax-brief skill of Anthropic's Claude for Financial Advisors plugin, a read that Claude finishes inline, instead of through a subagent, follows the plugin's provider file for that system where one exists, just as the dispatched read would. The procedure is exact. Before its first call to the system, Claude lists this directory:

```
${CLAUDE_PLUGIN_ROOT}/providers/
```

If the directory holds a folder named for that system, Claude reads every file in it and follows it for the whole read. The analyst can look for that listing ahead of the first inline call.